Complex service issues need a smooth handoff to people, and one design from Anthropic divides that work three ways. Sentiment and complexity scores are watched by Amazon Connect, which starts an escalation workflow when one is needed. A detailed summary of the history, the resolutions attempted and recommendations comes from Claude. Experts can give real-time guidance through Lambda functions while the customer's experience continues uninterrupted. Anthropic's financial services guide to building autonomous AI agents names this escalation and human-in-the-loop design.